A travel-planning agent on Claude Fable 5.1 checks flights, hotels and train times through a long chain of tool calls, meaning requests to functions the developer supplies. Testers stare at a quiet screen and assume the app has frozen. The system prompt still holds a line from an earlier version: "Don't narrate your steps."

Two things combine here. Claude Fable 5.1 tends to write few progress updates during long tool-calling turns, and the leftover line holds back what it might otherwise write.

The remedy has two steps, in order. First, remove any instruction that holds updates back, such as that no-narration line. Then ask for updates explicitly, in wording suited to the product:

```text
While you work, give the traveler short updates on what you have checked and what comes next.
```

The Claude Fable 5.1 prompting guide treats this under "Ask for user-facing progress updates."